A licensing negotiator wants one picture showing how a strong phase 2 number shrinks to the effect expected in phase 3, and she is wary of steps added for decoration.

In the Clinical Trial Forecast skill (anthropics/life-sciences), the sim_finalize prompt assigns this to `effect_waterfall.png`, the figure that opens the report. It starts at the reported phase 2 effect, adds one bar per adjustment the parameter sheet actually applies, in the order the model applies them, reaches the median true phase 3 effect, and ends at the observed effect conditional on success. Claude must never split one parameter into several bars or add a bar for a mechanism the sheet prices inside another. The bars use the model's medians, so they sum to the true-effect median. The design's detectable difference and the 80%-joint-win threshold appear as horizontal reference lines.